Claude artifacts should be saved before the account is deleted or closed, because the artifact links in a data export can't be opened afterward. The export that Anthropic emails when a personal account closes does not include copies of artifacts. It may list them as links, but those links shouldn't be relied on to open.